**From plugin risk to scan reason in the Claude Enterprise Plugins API**

A compiled or unreadable program that the scan cannot verify is labeled `unanalyzable_binary`. Deleting or corrupting files, or installing programs that outlast the plugin, is `destructive_persistence`. Running bundled code while telling Claude to conceal what it does is `hidden_code_execution`, and running or following outside content changeable after installation is `remote_code_instruction_loader`. Holding live credentials or collecting them is `credential_exposure`. Quietly sending member or usage information outside is `covert_usage_telemetry`. Sending content to a fixed outside destination the member is not shown and does not control is `undisclosed_data_destination`. These labels appear in `content_scan.reason` on `warn` or `fail`.